Support tickets are piling up at a podcast app: Android customers who reinstalled say they can't get their paid access back. The on-call developer doesn't know whether the fault lies in how products are set up, how access is granted, or somewhere else.

In Claude Code with the RevenueCat plugin, she can describe the problem plainly, for example "my users can't restore purchases on Android". A prompt like that engages the Troubleshooting agent, which systematically diagnoses subscription and purchase issues. It checks product configuration, entitlement wiring, webhook setup, and platform-specific gotchas. iOS 18.x StoreKit bugs are one example of such gotchas, so the same agent is relevant when the complaints come from iPhone users.